# How to Review a Draft Against the k12-check-for-understanding Rules

The k12-check-for-understanding skill, part of Anthropic's k12-teacher-skills repository, directs Claude to build a small formative math check for students and a guide for the teacher. These steps test a draft against several of the skill's requirements.

1. **Confirm the focus.** The teacher should have agreed to the learning component, the one idea within the standard being probed, before the items were built. Every item must be scoped to it.
2. **Count the items.** The allowed range is 1–3, with no more.
3. **Trace the routes.** Wherever a response is routed to prior-grade or on-grade work, the coherence map must ground that route.
4. **Compare rigor and format.** The labeled rigor should match the standard, and the format should follow the rigor table.
5. **Inspect numbers and representations.** They must respect the grade's range and the constraints of the confirmed component.
6. **Count words in the written stems and choices.** Each student-facing sentence should run about 8 words in K–2 and about 15 in grades 6–8. Grades 3–5 allow about 12 words with at most one subordinate clause.
7. **Look for attribution.** Under the skill's data-use guardrail, curriculum guidance and misconception data inform item design and next-step wording internally only. No curriculum, publisher, or research-source attribution may appear in either file or in any chat message.
8. **Check originality.** Items have to be newly written, and retrieved student-facing text, contexts, or teacher notes must never be copied verbatim.